**Q: We need to pull a plugin out of all our Claude Tag Bundles. What order should I do things in?**

Start with your pipeline: delete the plugin from any list it sends, so it doesn't get put back. Next, use the Claude Tag API (beta, Claude Enterprise only) to list your Bundles, the objects that give Claude tools in Slack, and read the plugins of each to see which ones hold it. Update each of those Bundles with its full list minus that plugin's ID. Some Bundles can't be changed through the API; if it refuses one, make that removal in claude.ai. Finish by removing the plugin in claude.ai from other attachment points, such as all of Slack, a workspace, or a channel.